**Crawl, walk, run has always been my rule for new models: trivial tasks first, harder ones later. Same for Claude Fable 5?**

Reverse the order. The recommendation for Claude Fable 5 is to start at the top of your difficulty range, with a task harder than you would assign to prior models. Have Claude Fable 5 scope the task, ask clarifying questions, and then carry it out.

Testing it only on simpler workloads tends to undersell its capability range. It is particularly effective at end-to-end work that takes a person hours, days, or weeks, and the teams seeing the best outcomes apply it to their hardest unsolved problems. Claude Fable 5 also performs reliably on more straightforward tasks, but those show less of what it can do.